**Already ran `apt update`, and I still get `E: Unable to locate package claude-desktop`. What else should I check for the Claude desktop app on Linux?**

Three checks narrow this down for the Linux beta of Claude Desktop:

```bash
sudo cat /etc/apt/sources.list.d/claude-desktop.list
dpkg --print-architecture
sudo apt update
```

The first should show the `deb` line for Anthropic's apt repository; if the file is empty or missing, add the repository again. The second should print `amd64` or `arm64`, as no other architectures have packages. In the output of the third, look for errors about `downloads.claude.ai`. A network or key error there means the repository was added but couldn't be reached or verified.

If the repository is in place and reachable and apt still can't find the package, install from a downloaded `.deb` file instead.